A concert promoter blocks uploads tagged "Tour Plans," yet a spreadsheet tagged "Tour Plans / Europe" reached Claude without a refusal. The developer's block list held a single ID, the parent's.

Here is how matching works in Inference hooks file checks (beta) on Claude Enterprise. When `file.sensitivity_labels.type` in a file frame is `found`, `labels` lists the Microsoft Purview sensitivity labels that Anthropic found, up to 16. The AI security server, which returns the allow or deny verdict, compares each `label_id` with the GUIDs of the labels it blocks and denies on a match.

A file names only the label that was applied. The spreadsheet carried the Europe sublabel's GUID, so the parent's GUID never matched. The fix is to add every sublabel's GUID to the block list. No match still doesn't prove a file is unlabeled, since `labels` can be empty or incomplete.